**`config` in Update Environment**

`config` is the optional body parameter of the Claude API's beta Update Environment method (`POST /v1/environments/{environment_id}`) that carries the updated environment configuration. It takes a `BetaCloudConfigParams`, a `BetaSelfHostedConfigParams` or null. One limit applies: the type of an environment is fixed at creation. When `config.type` differs from the type stored for the environment, the request fails with HTTP status 400 and the error code `invalid_config_type_change`.